# Forum thread: "My nightly pipeline broke in four places"

**Question.** I upgraded to Claude API version `2026-10-21`. My pipeline has a shell step using the `ant` CLI, a Python script and a Java job. The shell step runs `ant models list --beta "$BETA"`. Python fails with a `TypeError` on `client.models.list(betas=[beta])`. Java can't find `addBeta`, and its Text Completions call has disappeared from the SDK. What do I change?

**Accepted answer.** Three of these share a cause: beta headers for Models calls now go through a beta namespace.

In the shell, `ant models` commands don't take `--beta` anymore:

```bash
ant beta:models list --beta "$BETA"
```

In Python, both `client.models.list()` and `client.models.retrieve()` reject `betas` with that `TypeError`. The `betas` key is also gone from `anthropic.types.ModelListParams`. Use:

```python
page = client.beta.models.list(betas=[beta])
```

In Java, the builders in `com.anthropic.models.models` no longer have `betas` or `addBeta`. Classes with the same names live in the beta package, so switch both imports along with the call:

```java
import com.anthropic.models.beta.models.ModelListPage;
import com.anthropic.models.beta.models.ModelListParams;

ModelListPage page = client.beta().models().list(ModelListParams.builder()
    .addBeta(beta)
    .build());
```

The fourth break is a separate removal. Text Completions is a legacy API that newer models and features don't support. It is removed from the Java SDK, from the TypeScript, Go and Ruby SDKs, and from the `ant` CLI, so moving that call into your shell step won't help. Port it to the Messages API.